# Handover memo: the build-help assistant

To whoever maintains this next: here is why our Claude Managed Agent is configured the way it is. It answers engineers' questions about failed builds and updates Linear tickets.

**Why sessions start with `user.message`.** A session is one run of the agent, and it can be kicked off with `user.define_outcome` or with `user.message`. We use the message. That event is meant for conversational sessions, for agents answering a stream of questions or requests, and for runs that change records in outside systems instead of producing an artifact. This assistant fits all three descriptions.

**How Linear is authenticated.** The agent declares the Linear MCP server. We made a vault with `vaults.create()`, though an existing vault would have done, and added the credential with `vaults.credentials.create()`. If you declare another MCP server, repeat that second call for it. MCP credentials are matched to servers by URL, and they refresh automatically.

**Why the environment is `self_hosted`.** The assistant reads build logs and caches that sit on our build machines, data the cloud container won't have. A self-hosted environment, where our own worker executes the tools, is the fit for that case. It also fits when tools must run on a team's own infrastructure or when secrets can't leave it. An agent with none of those needs belongs in a `cloud` environment, so don't copy this choice by habit.

**If we move to Claude Platform on AWS.** Two things differ there for a self-hosted setup. The worker would authenticate with IAM in place of an environment key, and sessions there can't attach memory stores.